One parser, two products: a company selling fleet maintenance software wrote a function that pulls a stronger model's guidance out of Messages API responses. It then pointed the same function at a new Claude Managed Agents (beta) session and got nothing back.

The advisor, a model consulted mid-turn for strategic guidance, exists on both surfaces, but each configures and delivers it differently:

| | Messages API | Managed Agents |
|---|---|---|
| Configured as | server tool `advisor_20260301` | `advisor` member of the agent's `multiagent` block |
| Advice arrives in | `advisor_tool_result` blocks | thread events |

The existing parser looks for `advisor_tool_result` blocks, which a Managed Agents session does not use for advice. The session side needs its own handler, one that watches for `agent.thread_message_received` with `from_agent_name` set to `anthropic.advisor`. Configuration differs too: the Managed Agents member takes only `type` and `model`, as in `{"type": "enabled", "model": "claude-opus-5-6"}`.